On a sticky note beside her monitor, a marketing coordinator named Priya keeps a home-made list of good habits for working with AI. The list has three entries, and she has no idea what she is missing or what to try differently on Monday morning.

Claude Academy offers a fuller version in the tutorial "The 4 Ds of AI Fluency — Behavioral Indicators". The four Ds are Delegation, Description, Discernment, and Diligence. The tutorial gives a full list of the AI fluency behaviors cited in the Anthropic Education Report. It is built as a quick reference: it shows what each behavior looks like, alongside specific tactics to try in day-to-day work. Priya will find it under "Start here" in the "Collaborating with AI" collection.